A provisioning job for an Anthropic organization might add workspaces with an Admin API key and then move on to registering a new telemetry destination. That second step needs a different credential. Creating, changing and deleting telemetry destinations all require OAuth, just as the Admin API's service account, federation issuer and federation rule endpoints do. The job should run those requests with an `org:admin` OAuth token in `ANTHROPIC_AUTH_TOKEN` and with `ANTHROPIC_API_KEY` cleared, since the SDK and `ant` CLI prefer a key when both exist.